# Earlier compatible releases of Claude Code plugins

A Claude Code plugin release can set an `engines` range, which states the Claude Code versions it supports. When the newest release's range excludes a user's version, the author can still serve that user by tagging an earlier release that supports it. The user can then get the earlier release in two situations: installing from the author's marketplace, or updating from a lower plugin version. Both require Claude Code v2.1.323 or later.

For a marketplace entry with a `github`, `url`, `git-subdir`, or relative-path source, the mechanism rests on git tags. Every release needs a `version` in `plugin.json` and a tag pushed to the repository that hosts the plugin. Tagging a release after the fact starts with checking out its commit.

The search is bounded. Claude Code tries at most five tags, beginning with the highest. Pre-release versions are passed over, and so is any tag at or above the version of the out-of-range release. Two habits follow from this. The author keeps a compatible release among the five highest tags, and increments `version` whenever the `engines` range changes.

Where the range is written also affects the outcome. It belongs in `plugin.json`, not in the plugin's entry in `marketplace.json`. If the entry carries a range and an earlier release sets none of its own, Claude Code applies the entry's range to that release. An older release can then be ruled out for the very users it was tagged to serve.